**Kickoff for our Claude ticket routing project is Monday. An API credential is all I need, correct?**

A credential is one of four prerequisites for routing support tickets with the Claude API:

1. The Anthropic SDK, installed.
2. A Claude API credential. Workload Identity Federation is one option when a service makes the calls, and CLI sign-in is one option on your own machine.
3. Access to your existing support ticketing system, plus familiarity with it.
4. A sample set of historical support tickets for testing.

The last two items concern your support operation rather than the API. If someone else administers the help desk, ask that person before Monday for access and for a batch of past tickets.